A community radio station's playlist tool has a Cancel button that halts the agent's current job. A presenter pressed it seconds after the agent added two song notes and removed a retired jingle's note. The next day the additions were there, and so was the jingle.

The button stops the session's work item, and Claude Managed Agents (beta) treats that like a graceful worker stop during a session. In a self-hosted sandbox, the worker still uploads new and changed memory files and removes the store directories under `/mnt/memory/`. It sends no deletions.

A memory the agent deleted locally therefore stays in the memory store, unless an earlier sync had already deleted it there. With the default deletion setting, `"enabled"`, that happens only once a later sync confirms the file is still gone. The jingle note has to be deleted again.